**Q: We're building the image for a Claude Managed Agents worker. Can it be minimal, with Anthropic supplying the tooling at session start?**

Don't count on that. A self-hosted sandbox has whatever your worker provides, so a language runtime or package that you leave out won't be there when the agent runs a command. Preinstalled runtimes and packages belong to the cloud sandbox, where each session's Linux container arrives with common languages, databases and utilities already installed. That set is one of the features you give up when you self-host Claude Managed Agents (beta). Work out which runtimes and packages your agent's commands need, and have your worker provide each of them.